A Linux machine, an Apple silicon Mac, and a Windows PC with WSL (Windows Subsystem for Linux) are the three kinds of hardware that can serve as a server, lab machine, or cluster for Claude Science code. The list for the "your own computer" option is Macs, Linux computers, and Windows PCs, with two version minimums for the Claude desktop app: 19.17116 or later on a Windows on Arm PC, and 19.9903 or later on an Intel Mac.